# Review of a change plan: multiple identity providers in Claude

The plan under review comes from a parent organization enrolled in centralized management that uses multiple identity providers, a beta feature on Enterprise plans and Claude Platform. Four of its assumptions need correcting.

**Plan: "Groups from our test provider stay out of view."**
They don't. Until group availability is available, each Enterprise child organization admin sees all synced groups from all identity providers under the parent, test providers included.

**Plan: "Removing someone from the Okta directory revokes their role."**
Only if no other directory (the users and groups a provider syncs through SCIM) still grants it. People are identified by email address, so one address in two directories is a single person holding the highest matching role in the mappings table, whichever directory supplies it.

**Plan: "Just-in-time (JIT) users combine roles from every provider."**
With JIT provisioning, the role is taken from the mappings of the identity provider the person last signed in through.

**Plan: "We'll turn off our last directory briefly, reconnect it, and provisioning will resume."**
Removing the last connected directory moves child organizations that used directory sync to invite-only provisioning, in which admins add users by invitation. This happens whether the directory is turned off or its provider is deleted while another provider remains. Removing the last connected single sign-on (SSO) does the same and goes further: JIT organizations also become invite-only, and Require SSO turns off on every domain of the parent organization.

Connecting a directory afterward doesn't restore the earlier modes automatically. The plan needs an added step in which an admin of each affected child organization opens that organization's admin settings and chooses SCIM directory sync or JIT again.